From generic on the first attempt to 70% there on the hundredth: that is how one HubSpot director described the memos Claude wrote over time. What made the difference was a memo-writer skill holding the director's voice and decision frameworks so they did not need to be re-prompted. Daniel Jacobson, Director of Product Management for Developer Products, drew from this the lesson that skills compound while prompts don't, and made building skills instead of prompts the first recommendation for teams adopting Claude Cowork.